Marisol maintains a plugin catalog for a university lab. It loads, but `claude plugin validate` warns about a missing description, and she would also like her editor to suggest field names.

Optional top-level fields in the Claude Code `marketplace.json`, which defines a plugin marketplace, cover both wishes. `description` is text shown to users, and adding it addresses the warning. `$schema` takes a JSON Schema URL for editor autocomplete; Claude Code ignores it at load time. `version` records the marketplace manifest version.

```json
"description": "Plugins for the genomics lab",
"version": "1.0.0",
"metadata": { "pluginRoot": "./plugins" }
```

She could instead place the first two values under `metadata.description` and `metadata.version`, which are alternate locations for the same fields. `metadata.pluginRoot` has a different job: it names the directory that bare plugin source names resolve under.